**Meeting SDK, Video SDK or REST: how the Zoom plugin separates them**

The partner-built Zoom plugin in Anthropic's `anthropics/knowledge-work-plugins` repository is a Claude plugin for planning, building and debugging Zoom integrations. Its cross-product reference skill, `zoom-general`, classifies a developer's request and passes it to a more specific skill. One of its tables, the "SDK vs REST Routing Matrix (Hard Stop)", gives a correct path and a forbidden path for each of four intents.

Embedding a Zoom meeting in an app's own UI belongs to `zoom-meeting-sdk`. The matrix rules out answering such a request with a REST-only `join_url` flow, and a guardrail adds that a request for SDK embed or join behavior stays in the SDK path.

A custom web UI for a real Zoom meeting belongs to `zoom-meeting-sdk-web-component-view`, and `zoom-video-sdk` is the wrong route for it. The skill prefers the component view skill whenever a prompt says "meeting" along with custom UI, video, layout or embed.

A custom video UI or session app is the case for `zoom-video-sdk`, and neither Meeting SDK nor REST meeting links should be offered in its place. The dividing line between this row and the previous one is the product being built: `zoom-video-sdk` is used only when the user is making a custom session product rather than a Zoom meeting.

The fourth intent, getting browser join links or managing meeting resources, goes to `zoom-rest-api` and should not turn into a Meeting SDK join implementation. The skill also confines the REST path to resource management, reporting or link distribution. The one exception is a user who explicitly requests a mixed architecture.